Changing effort partway through a Claude Messages API conversation without losing the prompt cache is possible, though not by editing the top-level effort, which can invalidate cached content. The option that preserves the cache is the per-message form of effort. Before relying on it, confirm that the model in use and the request's `thinking` setting both accept it, since the cache is kept only where they do.